**Q: Can I skip ingesting the Access Transparency feed if we already pull CloudTrail for the key we gave Claude?**

Not if you want a record of individual human reads. For an organization that has both customer-managed encryption keys (CMEK) and Access Transparency, the two sources do different jobs. The Access Transparency feed, delivered through the Compliance API Activity Feed, is the per-access record: each view of covered content by Anthropic personnel writes an `anthropic_access` event. Your cloud KMS audit log (CloudTrail here, or Cloud Audit Logs or Azure Monitor on other clouds) gives independent confirmation of key usage patterns. It can't replace the feed, because keys are cached briefly and one human read may leave no separate decryption entry.